**A successful Claude call, but no help in it**

*Support engineer, puzzled:* A customer says our assistant "wouldn't answer." We call the Claude API. Is there a structured signal for this, and can we recover in the same session?

*Answer:* There is a signal: a request that Claude declines, called a refusal, comes back with `stop_reason: "refusal"`. Check that field on the response. Recovery is often possible because a different Claude model can usually answer the declined request. Your code spots the refusal, sends the request to a second model, and keeps the conversation going on that model. "Usually" is not a guarantee, though. The second model may decline as well, so plan for the case where the customer still gets no answer and your app shows its own message.